Seating charts for a community theater arrive as schema-bound JSON, a "working on it" panel displays the model's reasoning, and box-office staff sometimes fix typos in earlier messages. The developer is choosing between Claude Sonnet 5.6 and Claude Opus 5.6 and asks whether the cheaper model avoids the newer behaviors.

It doesn't. Claude Sonnet 5.6 carries the same changes as Claude Opus 5.6, except that data retention isn't required. On both models:

- Structured outputs and strict tools, which hold output to a schema, can stop with `schema_enforcement_failed`. Handle that outcome before parsing the seating JSON.
- Thinking text requested with `display: "summarized"` arrives only when the thinking block ends, so the panel fills at that point and not gradually.
- The history-editing check, which concerns changes to earlier turns, is enforced for every account. Send typo fixes as new messages.